`server_tools.code_execution.supported` in the Claude Models API is `true` when a model accepts at least one version of the code execution tool. A similarly named flag, the top-level `code_execution.supported`, answers another question: whether code that Claude runs in that tool can call the other tools in the request, as in programmatic tool calling. The two can disagree, as they do for Claude Haiku 4.5:

```
server_tools.code_execution.supported: true
code_execution.supported: false
```